A principal with read-only access on Claude Platform on AWS can download file bytes, because `GET /v1/files/{id}/content` shares its IAM action with the metadata route `GET /v1/files/{id}`. That action is `aws-external-anthropic:GetFile`. The remaining file operations each have their own: creating through `POST /v1/files` takes `CreateFile`, listing through `GET /v1/files` takes `ListFiles`, and removal through `DELETE /v1/files/{id}` takes `DeleteFile`. CloudTrail classes file activity as Data events, its category for data-plane operations.